**Q: Is there a Paddle plugin for Claude, and what is it for?**

Yes. Paddle is listed as a plugin on the Claude marketplace at claude.com/marketplace/plugins/paddle, where the page offers an "Add to Claude" link. The listing sums up its purpose in one line: "Read your Paddle account data and take actions across pricing, billing, and integration workflows." That description covers two kinds of work. Claude can read data from the user's Paddle account, and it can also act in that account. The actions fall into three areas: pricing, such as regional pricing and migrations; billing, such as investigating failed payments; and integration, such as configuring webhooks.